**Q: I figured arbitration was the preferred way to settle NDA disputes. Does the triage-nda skill in Anthropic's legal plugin look for an arbitration clause as a good sign?**

No, it looks for the opposite. The `triage-nda` skill (knowledge-work-plugins repository) tells Claude to check that a standard NDA has no mandatory arbitration, on the stated ground that litigation is generally preferred for NDA disputes. That is one of three checks on governing law and jurisdiction. The other two are that the NDA names a reasonable jurisdiction, described as a well-established commercial jurisdiction, and that the terms are consistent, with governing law and jurisdiction in the same or related jurisdictions.